**I'm building a metrics dashboard for our Claude integration in PHP. Which response fields should I log to prove prompt caching is working?**

Log two counters from the `usage` object of each message. The Anthropic PHP SDK exposes them in camelCase:

```php
echo $message->usage->cacheCreationInputTokens . "\n";
echo $message->usage->cacheReadInputTokens . "\n";
```

`cacheCreationInputTokens` covers the creation side, the input tokens put into the prompt cache. `cacheReadInputTokens` covers the read side, the input tokens that came from it, which is what shows a hit. Setting `cacheControl` on a block, or passing the top-level `cacheControl:` argument, requests caching; these two fields are how you verify the result. Record both per request so the dashboard separates cache creation from cache reads.